Citations give a sentence-based Claude product a way to check its replies before end customers see them. In a non-promptable offering, one whose limits the product enforces, the builder has Claude answer only from sources the builder controls. Every reply is then verified against that content using citations, and the check happens ahead of display. Citations can't share a request with structured outputs.